# Handover memo: gateway and sign-in items from Claude Desktop v4.16336.0

To the next administrator of our third-party (3P) Claude Desktop deployment: four items from the release of 2026-11-03, which bundled Claude Code 2.1.317, touch the gateway, certificates, accounts and cost display.

First, certificates. Sessions in all deployments started ignoring cross-certificates that link an old private root certificate authority (CA) to its renewed version in the certificate store. Trouble arises when the CA that issues a gateway's or proxy's certificate refers to one by serial number through its Authority Key Identifier. The symptom is `UNABLE_TO_GET_ISSUER_CERT_LOCALLY`, and the cure is placing that issuing CA in the store.

Second, Auto mode. The 3P setting `inferenceGatewayAutoModeServerChecks` lets the provider behind the gateway check risky Auto mode actions. It stays off until someone enables it, and it was introduced as temporary. When enabled, it sends the provider session details, among them folder paths and a user name.

Third, Console sign-ins. Where a device profile has a `forceLoginOrgUUID` list, the app began writing a warning to its log and diagnostic report if a Claude Console sign-in belongs to an unlisted organization. A later release was announced as allowing listed organizations only, so the Console organization's ID belongs on the list.

Fourth, cost display. With `inferenceModelPricingEnabled` on, the estimated cost of each session had been visible only on the Usage page. The release put it above the message box in Cowork, Chat and Code as well. On devices with `sessionStatusLine` set, that spot shows the status line program's output in place of the cost.